**Exercise: audit a birdwatching app's domain lists**

*Setup.* A birdwatching app calls Claude through the Messages API. To limit which sites the web tools reach, its developer set domain lists directly on the `web_search` and `web_fetch` tools in the request, which is where the Messages API expects them. The search tool has a `blocked_domains` list (hosts it can never reach) of 71 entries. The fetch tool has this `allowed_domains` list (the only hosts it can reach):

```json
"allowed_domains": [
  "birds.example.org",
  "example.net/sightings",
  "vögel.example"
]
```

The developer now wants the same lists in Managed Agents, where the feature is in Beta.

*Questions.*

1. Which field names change?
2. Can the search list move as it is?
3. Which fetch entries need work, and why?

*Answers.*

1. Neither changes. Managed Agents uses `allowed_domains` and `blocked_domains` too, so the names carry over even though the contents must satisfy tighter rules.

2. It cannot. In Managed Agents, any single list, whether it allows or blocks, holds 64 domains at most. At least seven of the 71 entries have to go. The Messages API does not apply this cap.

3. Two of the three need work. `birds.example.org` is an ASCII domain with no path and can stay. `example.net/sightings` includes a path, which an agent toolset does not permit for `web_fetch`, and this no-path rule separates Managed Agents from the Messages API. `vögel.example` contains a non-ASCII letter, and Managed Agents requires ASCII domains. The Messages API accepts Unicode entries, though it recommends against them.